Have a safe storage location, such as a secrets manager, ready before you generate credentials for the Claude API in the Claude Console. The reason is that the complete secret is displayed a single time and should be copied straight away. Misplacing it later means creating another key. This one-time display applies to the Developer API key, which code uses to call Claude.